The helpdesk at a bookstore chain has a lookup tool for staff who want yesterday's browser conversation with Claude back. It works for some employees and returns nothing for others. The tool keeps only records whose `product_surface` is `claude_in_chrome`.

That value covers just one of three kinds of Claude in Chrome conversation in the Compliance API for Claude Enterprise:

| How it ran | Where it is returned |
| --- | --- |
| On the user's machine (classic side panel or scheduled shortcut) | Local session endpoints, `claude_in_chrome` |
| In the side panel, as a Cowork session in the cloud | Remote session endpoints, `cowork_remote` |
| In the side panel, as a chat in the unified Claude experience | Chat endpoints |

No field on a remote session or a chat identifies it as a Claude in Chrome conversation, so no better filter exists. The tool needs to retrieve all `cowork_remote` sessions and all chats in addition to the local sessions.